**Our group already has AI for Science credits, but the project has grown a lot since we applied. How do we ask Anthropic for a different allocation?**

Submit an updated application. When a research program's needs change significantly over time, Anthropic asks it to send a new version of the AI for Science Program application so that potential adjustments to the credit allocation can be discussed. The form collects details about your team and research project, so describe how those have changed since your original submission. An updated application opens a discussion about possible adjustments to your API credits; it does not guarantee a change.